# Decision guide: where to send a Claude refund request

The place where you bought your paid Claude plan decides who handles the refund.

**You paid on Claude for iOS.** Go to Apple. The subscription was purchased through the Apple App Store, Apple processed the payment, and only Apple can review and issue a refund. Claude's Support team has no access to App Store charges. Sign in at reportaproblem.apple.com with the Apple Account that made the purchase, choose "I'd like to" and "Request a refund," pick a reason, click "Next," select the Claude subscription, and click "Submit." Apple grants refunds at its discretion, and the same site shows the status of the request. The request leaves the subscription running, so cancel it separately to avoid future charges.

**You paid on Claude for Android and the subscription is active.** Contact Claude's Support team. Support must check your eligibility before it can help with a refund, so include the relevant details in your first message.

**You paid on Claude for Android and the subscription is inactive.** Contact Support with one of two identifiers: the email address associated with your Google Play account, or your GPA order number. The order number is on the Google Play receipt and has the format GPA.xxxx-xxxx-xxxx-xxxxx.

**You have another payment that the Terms of Service define as refundable.** Use the support messenger in your account. After logging in, click your initials or name at the lower left, select "Help" and "Get help," and open the messenger on the right. Click "Send us a message," "Accept," and "Claude Refund Request." Choose a reason, follow the eligibility prompts, and, if you qualify, continue there to cancel and refund the plan.